**Q: A teammate who used Bedrock keeps telling me to choose a regional endpoint and budget for the premium. We call the Claude API directly, though. Does that advice apply?**

That advice belongs to the partner-operated platforms. Regional endpoints on Amazon Bedrock, and regional and multi-region endpoints on Claude Models on Google Cloud (Google managed), include a 10 percent premium over global endpoints, starting with Claude Sonnet 4.5, Claude Haiku 4.5, and Claude Opus 4.5.

The first-party Claude API is global by default. It has separate data residency options with their own pricing. For Claude 4.6 and later models, you can request US-only inference through the `inference_geo` parameter, which applies a 1.1x multiplier to all token pricing categories. Base your estimate on that first-party data residency pricing and not on another platform's endpoint types.